**I flagged the first entry in my `tools` list for caching, expecting the rest to follow. Did I get the direction backwards?**

Yes. In the Claude Messages API, a `cache_control` marker on a tool caches that tool and every tool defined before it as a single prefix. To cover all definitions, put `"cache_control": {"type": "ephemeral"}` on the last tool only:

```json
"tools": [
  {
    "name": "get_weather",
    "description": "Get the current weather in a given location",
    "input_schema": {
      "type": "object",
      "properties": { "location": { "type": "string" } },
      "required": ["location"]
    }
  },
  {
    "name": "get_time",
    "description": "Get the current time in a given time zone",
    "input_schema": {
      "type": "object",
      "properties": { "timezone": { "type": "string" } },
      "required": ["timezone"]
    },
    "cache_control": { "type": "ephemeral" }
  }
]
```

Here `get_weather` is cached along with `get_time` although it carries no marker.